**Q: We've prototyped an agent with the Claude Agent SDK and want to ship it as part of a product for our customers. Which terms apply once it's customer-facing? Do they change?**

The same terms continue to apply. Use of the Claude Agent SDK is governed by Anthropic's Commercial Terms of Service (https://www.anthropic.com/legal/commercial-terms), and that includes cases where you use the SDK to power products and services that you make available to your own customers and end users.

There is one exception. To the extent a specific component or dependency is covered by a different license, as indicated in that component's LICENSE file, that part is excepted from the Commercial Terms. Check the LICENSE files of the components and dependencies you ship to see whether any carry a different license.